The download directory of a driver for `browser_toolset_20260801`, the browser toolset in the Anthropic Python SDK, should be one dedicated location. Keep it outside every upload root (the directories from which the file policy permits uploads) and out of reach of the other tools the model can call. A layout with `/task/uploads` as the upload root and `/task/downloads` for downloads keeps the two apart. You point the driver at this directory yourself, since `download_dir` on `BetaLocalFilePolicy` does not move downloads.